The AI Governance Plugin, named `ai-governance-legal`, is part of Anthropic's claude-for-legal repository on GitHub. It supports the workflows of in-house AI governance counsel in four areas: use case triage, AI impact assessments, vendor AI review, and regulation-to-policy gap analysis. The plugin is built around a team practice profile, which it learns from three kinds of material: the team's AI policy, a reference impact assessment, and the team's key vendor AI agreements.